The Zoom plugin is a partner-built Claude plugin for planning, building and debugging Zoom integrations. It lives at `partner-built/zoom-plugin` in Anthropic's `knowledge-work-plugins` repository on GitHub. Its `video-sdk` skill contains a guide titled "Video Rendering", stored at `skills/video-sdk/web/examples/video-rendering.md`, which explains how to render video with the `attachVideo()` method in the Zoom Video SDK for Web.

```javascript
const element = await stream.attachVideo(userId, VideoQuality.Video_360P);
```